A research nurse notices that some participants volunteer complaints on their own, while others mention a symptom only when she asks about it by name. She wants to know whether these are treated as different kinds of report. The clinical trial protocol template in the clinical-trial-protocol skill of Anthropic's anthropics/healthcare repository does separate them.

An unsolicited adverse event (AE) occurs without any prompting, or in response to a general question such as "Have you noticed anything different since you started the study; began the study intervention, etc." A solicited AE is one that is specifically asked about, as in "Have you noticed any dry mouth since you started the study medication?" The difference lies in how the report arose. An answer to the nurse's open-ended question still counts as unsolicited, while an answer to a question naming a particular symptom counts as solicited.